**Glossary: terms that come up around Claude's code execution tool**

These entries cover the Claude API tool that runs Claude's Bash commands and file operations in a sandboxed container.

**Dynamic filtering.** A feature of the web search and web fetch tools in which Claude narrows results inside the code execution environment, so the filtering happens before anything enters the context window. The API sets up the required code execution by itself, and a request does not need to list the code execution tool for this purpose.

**Programmatic tool calling.** The ability of code running in the sandbox to call the other tools in the same request.

**`code_execution_20260521`.** The newest current tool version. Its runtime is identical to that of `code_execution_20260120`. What changed is the tool description, which informs Claude that each Python cell in programmatic tool calling has 90 seconds of wall-clock time, letting Claude budget cells that run long.

**`detection_timeout`.** The status message found in the output of a Python cell that ran past that 90-second limit. It arrives in an ordinary code execution result whose `return_code` is non-zero.

**`execution_time_exceeded`.** An error code with a wider scope. The API returns it when an entire code execution tool call goes over the maximum execution time. It is a separate mechanism from the per-cell limit.

**`capabilities.server_tools.code_execution.supported`.** The Models API value that says whether a model accepts the code execution tool. It is the one to read before sending a request.

**`capabilities.code_execution`.** A top-level Models API value with a similar name and a different meaning. It reports whether code running in the tool can call the request's other tools, as in programmatic tool calling, and it should not be used to test whether the tool is accepted.